At startup, a Ruby service that writes captions for a stock-photo marketplace logs a few details about its Claude setup. One line, added long ago, reads a version string from the SDK:

```ruby
puts Anthropic::VertexClient::DEFAULT_VERSION
```

The team is now upgrading to the Claude API Ruby SDK release that uses API version `2026-10-21`, and this line has to change. That release removes two constants from the platform clients: `Anthropic::VertexClient::DEFAULT_VERSION` and `Anthropic::BedrockClient::DEFAULT_VERSION`. Code that refers to either one is pointing at something that no longer exists.

Before upgrading, search the whole project for `DEFAULT_VERSION`, including initializers, scripts and specs, and remove or rewrite each reference to those two constants. For the caption service, the startup log line is the only use, so deleting it is enough. A sibling service that goes through `Anthropic::BedrockClient` needs the same search.